**Rows in the Claude spend report CSV**

The spend report CSV exported from Analytics on Claude Team and Enterprise plans has rows that each represent one person's usage of one model. Spend in a row is summed across the entire date range selected for the export. Fields include the user's email, the account UUID, the product, and the model and model family. Product values include Chat, Claude Code, Cowork and Office Agents. Office Agents aggregates usage from the Claude add-ins for Excel, PowerPoint and Word.